`OldestQueuedAt`, `WorkersPolling`, `Depth` and `Pending` are the C# and Go SDK names for the four data fields in self-hosted Claude Managed Agents (beta) queue stats. They correspond to `oldest_queued_at`, `workers_polling`, `depth` and `pending` in the JSON from `GET /v1/environments/{environment_id}/work/stats`. The Java and PHP SDKs rename the two multiword fields, using `oldestQueuedAt` for the oldest item's timestamp and `workersPolling` for the count of recently polling workers.